**The doctor's appointment test for multi-tool use**

"Set a reminder for my doctors appointment. Its 177 days after Jan 1st, 2050." is the request used to test multi-tool use in the Claude Academy course on Claude with Google Cloud's Vertex AI. In the course's Python example, Claude first explained what it needed to do. It then called the `add_duration_to_datetime` tool, which calculated June 27, 2050, and finally called the `set_reminder` tool with that date.